A credit analyst at an insurance company suspects that a corporate bond is expensive compared with its peers. He wants to see what makes up its spread and how it would hold up under stressed market conditions.

In the LSEG Financial Analytics Plugin, a partner-built plugin in Anthropic's `anthropics/financial-services` repository, he runs:

```
/analyze-bond-rv
```

This command analyzes bond relative value, with spread decomposition and scenario stress testing, so it addresses both of his questions in one workflow. The domain knowledge comes from the plugin's `bond-relative-value` skill. That skill covers spread frameworks, the three spread measures G-spread, Z-spread and OAS (option-adjusted spread), and rich-cheap analysis, which is the question of whether a bond looks expensive or inexpensive. The plugin works on LSEG data, so he needs valid LSEG MCP Server credentials and the relevant data entitlements.